**`messages.stream` with structured outputs (Ruby SDK)**

`anthropic.messages.stream` accepts `output_config`, so structured outputs, which constrain Claude's reply to a schema, work with streaming in the Anthropic Ruby SDK. `stream.text` yields the raw text as it arrives. The parsed object is available only after the stream completes, and you read it from `stream.accumulated_message.parsed_output`. Below, `anthropic` is an `Anthropic::Client`.

```ruby
class FamousNumber < Anthropic::BaseModel
  required :value, Float
end

class Output < Anthropic::BaseModel
  required :numbers, Anthropic::ArrayOf[FamousNumber]
end

stream = anthropic.messages.stream(
  model: "claude-sonnet-5-6",
  max_tokens: 1024,
  messages: [{role: "user", content: "give me some famous numbers"}],
  output_config: {format: Output}
)

stream.text.each { |text| print(text) }
stream.accumulated_message.parsed_output
```